Kenji, a freelance backend developer, set up Claude Code to refuse any shell command containing a live key. It keeps the key out, but each refusal also stops work that would have been fine without the key. He wants the key gone and the command alive.

A PreToolUse hook, code that Claude Code runs before a tool call, gives him two options. Blocking means returning `permissionDecision: "deny"`, which refuses the call. Redacting means returning `updatedInput` with a rewritten command, alongside `"ask"` or `"allow"`. For his case, the hook spots the `sk_live_` pattern and replaces the key with `REDACTED` before anything executes, so the command still runs without the secret. With `"ask"` he approves the rewrite first, while `"allow"` skips the prompt. Because `updatedInput` replaces the whole input object, he echoes back unchanged fields. Since a hook is deterministic code, it enforces this every single time.